**I already use AI for drafting emails and summaries. What would the Claude Academy course for scientists teach me that goes beyond that?**

AI Fluency for Scientists (beta) sets three learning outcomes. First, you learn to get help analyzing sensitive data without sharing the data itself. Second, you learn to ask for answers you can check, meaning the code, the assumptions and the sources are shown alongside the result. Third, you learn to hand off a whole workflow instead of a single task, and then to test whether you can trust what comes back. The course is aimed at working life scientists, whether bench, computational or clinical.